**Q: I'm about to run the skill from Anthropic's single-agent-loop-kit on my multi-agent repo. The first step only looks at things and doesn't edit my code, right?**

Right. Step 0, called Audit and written in `skill/steps/00-audit.md` of the GitHub repository anthropics/single-agent-loop-kit, tells Claude to do three things: find every agent in the system, write down what each one is, and give each one a verdict about what should happen to it. The instructions state that "Nothing changes in the code during this step." Claude does add records to the repo, such as an inventory at `single-loop/inventory.tsv`, but your agents, prompts and routing stay as they are. The kit is a reference implementation, not maintained, for moving a router-plus-subagents system toward one agent loop.